A volunteer treasurer at a community garden has been asked to find outside money for new raised beds. She already uses Claude to draft newsletters and wonders whether she can look for funding there too.

Granted is a plugin listed in the Claude marketplace for grant discovery. Its listing is at claude.com/marketplace/plugins/granted and carries the tagline "Discover every grant opportunity in existence." That line is the listing's own claim about the plugin's reach.

To get it, the treasurer opens the listing and selects "Add to Claude," a link that opens in a new tab. The listing describes natural-language search across federal, state and private foundation grants, which matches the job she was given.